**Where credentials go when Claude connects to Litmus Edge**

A user connecting Claude Desktop to a Litmus Edge deployment may ask where their credentials are kept and who receives them. The answer given on the Claude marketplace is that "your credentials are stored in the operating system keychain and sent only to that server." The server meant in that sentence is the Litmus MCP Server, run by the user on their own network. This claim comes from the listing for the Litmus MCP extension.